**Finding out who runs your account at work**

An architect at a mid-sized studio uses Claude through the studio's Enterprise plan. She drafts project briefs with it every day and has always assumed that, since she signs in with her own login, she alone manages the account and what is in it.

Claude for Work, meaning the Team and Enterprise plans, works differently. The organization designates a Primary Owner, and that person manages each member's Work account along with all of its associated data. The role includes requesting access to a member's user data through data exports and removing a member's access if necessary.

For the architect, the practical step is to learn who the studio's Primary Owner is. That is the person to contact about the studio's agreement with Anthropic or its internal usage policies.